**Q: How do I make sessions on my self-hosted Claude Code runner start in auto mode?**

A: Pin it from your wrapper script (the executable the runner starts in place of the Claude Code binary) or your `command` hook:

```bash
#!/bin/bash
exec "$CLAUDE_RUNNER_CLAUDE_BIN" "$@" --permission-mode auto
```

The flag goes after `"$@"` because Claude Code applies the last `--permission-mode` on the command line. The pin holds until a client such as claude.ai/code sets a mode.

Do this only where session containers have default-deny network egress and the rest of the deployment hardening. Routine tool calls, including `Bash` network requests, run with no human in the loop both in auto mode and on the default pre-approved tool set. Self-hosted environments are in public beta on Team and Enterprise plans.